Agreement between structure predictors counts only as correlated evidence when those predictors learned from the same public structure database; it is not independent replication. That applies to the predictors that design de novo miniprotein binders and the ones that check them in Anthropic's binder-gauntlet skill. For this reason the skill's file `references/honest-limits.md`, in the life-sciences GitHub repository, has the dossier describe each number in its sections 1–5 as a structure predictor's opinion.